# Troubleshooting entry: `Sandbox settings can't be changed here` in Claude Code

**Symptom.** You open `/sandbox` in Claude Code to adjust Bash sandboxing, the feature that limits where Claude's shell commands can write and which hosts they can reach. The command stops with `Sandbox settings can't be changed here`.

**Cause.** One of the following three keys is already set, either in managed settings or with the `--settings` flag:

* `sandbox.enabled`
* `sandbox.autoAllowBashIfSandboxed`
* `sandbox.allowUnsandboxedCommands`

A single one of these keys, in either place, is enough to produce the error.

**Diagnosis.** The fix depends on where the key comes from, so identify that first. Run `/status` in the session and read the line labeled **Setting sources**. The entry on that line tells you which of the two fixes below applies.

**Fix when the line lists `Command line arguments`.** The keys were supplied through the `--settings` flag. Take `sandbox.enabled`, `sandbox.autoAllowBashIfSandboxed`, and `sandbox.allowUnsandboxedCommands` out of that flag, and then restart Claude Code.

**Fix when the line lists `Enterprise managed settings`.** The keys live in managed settings, and an admin needs to change them. When you contact the admin, it helps to include the error text, the three key names, and what the **Setting sources** line of `/status` showed.